Getting into self-hosted Claude Managed Agents depends on whether one of your Claude Console organizations has been granted access already. Members of such an organization sign in to the Claude Console and then switch over to it. Anyone who still needs to request access does so by contacting their Anthropic account team.